**Reading one call line by line: `external_storage.list` in the Anthropic Python SDK**

The snippet below answers a question that platforms using Enterprise Frontier Safeguards (EFS) with customer-held buckets need to ask: which buckets has a given customer registered?

```python
client = anthropic.Anthropic()

storages = client.beta.organization.external_storage.list(
    user_profile_ids=["uprof_011CZkZCu8hGbp5mYRQgUmz9"],
)

for storage in storages:
    print(storage.id)
```

**`client.beta.organization.external_storage`** names the resource. External Storage is the Claude Admin API's term for these buckets, and the Python SDK places it under the client's `beta` namespace.

**`.list(...)`** corresponds to the HTTP request `GET /v1/organizations/external_storage`.

**`user_profile_ids=[...]`** narrows the result by customer. Over HTTP the filter is written `user_profile_ids[]`, and it accepts up to 10 user profile IDs. One value deserves care: an empty entry matches storage that your own organization holds. If a blank string slips into the list because a customer record lacked an ID, the filter will match your storage.

**The loop** prints the ID of every bucket returned.

Only the filter's spelling is covered here for other tools. TypeScript and Ruby keep Python's `user_profile_ids`. Rust calls a method, `.user_profile_ids()`, and Java calls `.addUserProfileId()`. C# writes `UserProfileIds`, whereas Go writes `UserProfileIDs` with a capital D. PHP uses `userProfileIDs`, with a lowercase first letter. On the command line, the CLI flag is `--user-profile-id`.